**`global` is both the default and the recommended location**

No configuration is needed to get the right location on Claude Models on Google Cloud (Anthropic managed). Leaving the setting empty yields `global`, and you should leave it there. Two controls can set the value: the `ANTHROPIC_GOOGLE_CLOUD_LOCATION` environment variable and, on the `ant` command line, the `--google-cloud-location` flag. If a script or deployment uses either one, it should hold `global`.